Anthropic-side proxies in Claude Managed Agents (beta) add credentials to a request after it has left the sandbox. For MCP tool calls, a proxy fetches the credential from the vault (the Anthropic-managed credential store) and attaches it to the outbound request. For GitHub repositories attached to the session, a git proxy works the same way, injecting the `authorization_token` of the `github_repository` resource into `git pull`, `git push` and GitHub REST calls.